**Worked Example: Mapping an SEO Task List to Semrush Skills - Automations.app**

Suppose a marketer at an online garden-supply shop has four search engine optimization (SEO) tasks involving Semrush. She adds Semrush Skills - Automations.app from the Claude marketplace. Its listing says it plans Semrush SEO workflows for keyword research, competitor analysis, technical audits, rank tracking, backlinks, content optimization, reporting, and API cost review. The order below is her own choice.

**Task 1: decide which pages to create.** Her seed topics, or starting subjects, are composting and raised beds. The matching skill is `semrush-keyword-research`, which plans Keyword Magic Tool research, filters the keywords by intent and relevance, and converts seed topics into prioritized page opportunities.

**Task 2: see where rival shops are ahead.** For this she turns to `semrush-keyword-gap`. It plans Semrush Keyword Gap comparisons, then ranks the terms that are missing or weak against relevant organic competitors.

**Task 3: sort a list of page improvement ideas.** The ideas come from Semrush On Page SEO Checker. With `semrush-on-page-opportunities`, they are put in priority order by intent, user utility, competitor evidence, and first-party performance.

**Task 4: check API usage terms.** Her last skill is `semrush-api-budget-review`, which plans a review of Semrush API quota, entitlement, licensing, and read-only queries. No requests are executed by this skill, so the result of the step is a planned review.